The team behind a tabletop-miniatures painting coach sends itself a congratulatory message every time one of Anthropic's investigation requests closes. Last week it celebrated a request that nobody had answered.

A closed Safety Case in Enterprise Frontier Safeguards (beta) doesn't always mean that the team's response arrived. The case file records why it closed in `status.reason.type`:

- `responded`: Anthropic has the team's response.
- `window_ended`: 7 calendar days passed from `created_at` with no valid response.
- `ended_by_anthropic`: Anthropic ended the case before those 7 calendar days were over.

Only `responded` should trigger the happy message. The notifier needs two fallback branches as well. Anthropic can add values to this list, and a closed file carries `status.reason` as `null` if Anthropic gave no reason, in which case there is no `type` to read.